The default AI impact assessment template in the aia-generation skill (ai-governance-legal plugin, anthropics/claude-for-legal repository) opens with an executive summary and continues through nine numbered sections:

1. System description
2. Affected parties
3. Data inputs
4. Decision-making and oversight
5. Accuracy and bias
6. Regulatory classification
7. AI policy consistency
8. Risks and mitigations
9. Recommendation

A "Cite check" notice closes the document.